The login redirect works on a crossword-building tool that runs purely as JavaScript in the browser, but the follow-up call to get tokens is blocked as a cross-origin request. Its author had picked **Public client** in the Claude Console because browsers are listed there.

The cause is that the token endpoint for signing in with Claude has no CORS support, so page scripts can't complete that call. The Console's listing doesn't change the recommendation for an app that runs only in a browser: add a back end, meaning a server that you run, and choose a confidential client.

The new server then authenticates the OAuth app with either a client secret or a client assertion (a signed JWT), set up on the app's **Client authentication** tab. Signing in with Claude is a Beta Service, so endpoints and behavior can change.